An esports tournament platform lets its stats agent run code with a broadcast partner's Claude API key. An admin approved the partner's organization so that the key would work, and the team now treats the arrangement as permanent.

On Claude Managed Agents (beta), adding an ID under **Trusted organizations for sandboxes** makes that organization's access tokens and API keys work in sandboxes as the session organization's own do. It doesn't make them something to keep there. The agent's tool settings, approvals and budget don't apply to calls made with a trusted organization's credentials, and malicious code in a sandbox can send the platform's data to a trusted organization.

The migration steps for `limited` cloud sandboxes leave the partner's key in place, so the team schedules a separate job. It moves the key's remaining calls out of the sandbox and removes the key, even if it sits in a vault.